`anthropic-version` and `anthropic-beta` are the two headers listed for Archive Workspace, the endpoint in the Claude API's beta organization API that is called with `POST /v1/organizations/workspaces/{workspace_id}/archive`. Both are optional. `anthropic-version` takes a string, for example `2026-10-21`. `anthropic-beta` takes an array of `AnthropicBeta` values.